Keeping branch protection rules intact and leaving the last word on PR creation with the user are the goals behind a default that can surprise newcomers: Claude finishes its changes, yet no pull request appears. What appears is a branch holding the new commits plus a link to a pre-filled PR submission page for the user to submit. This is the default behavior of the Claude Code GitHub Action, maintained in anthropics/claude-code-action.